A news aggregator's overnight agent is supposed to produce a briefing by 6 a.m. This morning the briefing is missing, yet the run on the company's self-hosted Claude Managed Agents server is recorded as a success. The developer's home-made monitor checks only that outcome, so it stayed quiet.

The word success has a narrow meaning here. The overnight job is a scheduled deployment, which runs an agent at set times, and the server starts a new session for each run. A run counts as a success as soon as its session starts, even if a model call then fails. A successful run therefore shows that the session began and leaves open whether the briefing was written.

To confirm that the agent finished the work, the developer reads the session history for that run. A monitor that cares about the finished briefing needs to be based on that history too.